A workspace ID travels in the headers of the example request that registers a KMS key on Claude Platform on AWS. Besides its AWS SigV4 credentials, the Create External Key curl command sets `Content-Type: application/json` and `anthropic-version: 2026-10-21`, then supplies `$ANTHROPIC_AWS_WORKSPACE_ID` in one more header. The Claude API and Google Cloud (Anthropic managed) examples have no such header. Its name is `anthropic-workspace-id`.